Network egress restriction for a Claude Code dev container means limiting the container's outbound traffic to just the domains that Claude Code needs. Those domains fall into two groups. Inference and authentication domains form the first. Telemetry and error reporting connections form the second, and these are optional and can be disabled.